**Q: I assumed the Intuit QuickBooks Plugin for Claude was just for reports and analysis. It can't actually create or record anything, right?**

That assumption is mistaken, because the plugin handles transaction work as well. With the Intuit QuickBooks Plugin for Claude, you can create, update, send, duplicate and schedule both invoices and estimates, and you can set up recurring invoices. It also records several kinds of entries: bills, expenses, payments, deposits, transfers and journal entries. Reports such as profit and loss or balance sheet are one part of what the plugin does with QuickBooks Online, and these invoicing and recording actions sit alongside them.